**No `.inputTokensTrigger(N)` on the context editing builder (Claude, Java)**

*I called `.inputTokensTrigger(N)` on the `BetaClearToolUses20250919Edit` builder and the compiler can't find it. Was it renamed?*

The edit builder has no such shortcut. For context editing, a beta feature of the Claude API Java SDK, the trigger is its own object of type `BetaInputTokensTrigger`. Build that object separately, then pass it to the builder of the edit.

The edit in turn belongs to the configuration you set with `.contextManagement(BetaContextManagementConfig.builder()...)` on a request sent through `client.beta().messages()`.

To get the exact setter names, run `javap` on both the edit class and the trigger class, with `-classpath` pointing at the SDK jar.